**Q: Can we swap the certificate authority on a live MCP tunnel without an outage, or does a tunnel trust only one?**

A tunnel in MCP Tunnels (private beta) holds at most two active CA certificates at a time, which allows rotation without downtime. Register a CA through the Tunnels API by posting its PEM text in the `ca_certificate_pem` field:

```shell
curl -X POST "https://api.anthropic.com/v1/tunnels/${TUNNEL_ID}/certificates" \
  -H "Authorization: Bearer $API_TOKEN" \
  -H "anthropic-version: 2023-06-01" \
  -H "anthropic-beta: mcp-tunnels-2026-02-24" \
  -H "Content-Type: application/json" \
  -d "{\"ca_certificate_pem\": $(jq -Rs . < ca.crt)}"
```

A `GET` on `/v1/tunnels/{id}/certificates` lists the tunnel's CA certificates, and `POST /v1/tunnels/{id}/certificates/{cert_id}/revoke` revokes one. Those two calls need the same `Authorization`, `anthropic-version` and `anthropic-beta` headers.